"Databricks UC", "Databricks Genie Agent" and "Databricks Search" are example names for Databricks connectors in Claude. An organization owner supplies a name when adding each custom connector. Unique names help because every Databricks server (the Functions Server, the Genie Agent Server and the AI Search Server) is added to Claude as a separate connector. The names are suggestions, and the owner can choose others.